**`run_agent`: the agent loop of the Claude Cookbook latency recipe**

`run_agent` is the single Python coroutine that runs any agent, lead or helper, in the Claude Cookbook recipe "Multi-agent teams under latency pressure and budgets". It is an ordinary Messages API tool-use loop with two additions. First, the shared team clock is stamped onto the newest user message before every API call. Second, when a helper finishes, its final text is posted to the lead's inbox. Tool calls from one turn run concurrently. The first addition looks like this:

```python
for _ in range(max_turns):
    if show_clock:
        line = stamp_elapsed(messages, clock)
```